# Worked example: one question to Claude on Vertex AI, from client to printed text

Suppose you want a one-sentence explanation of quantum computing from Claude, using the Anthropic Python SDK and Google Cloud's Vertex AI.

Begin with `AnthropicVertex`, the SDK class built for Vertex AI, which takes a region and a project ID. Your own Google Cloud project ID goes in place of the placeholder.

```python
from anthropic import AnthropicVertex

client = AnthropicVertex(region="global", project_id="your-project-id")
model = "claude-haiku-4-5@20251001"
```

Next, decide what kind of message the question is. The `messages` parameter describes the conversation between you and Claude, and it holds two kinds: user messages, which humans write as input for Claude, and assistant messages, which Claude has produced and sent back. Your question is human-written, so it is a user message. It is expressed as a dictionary whose `role` is `"user"` (the only other value is `"assistant"`) and whose `content` is the text itself.

Now send the request:

```python
message = client.messages.create(
    model=model,
    max_tokens=1000,
    messages=[
        {
            "role": "user",
            "content": "What is quantum computing? Answer in one sentence"
        }
    ]
)
```

The variable `message` does not hold a plain string. It holds a complex response object that includes lots of metadata alongside the answer. One expression pulls out only the words that Claude generated:

```python
message.content[0].text
```

The result is clean, readable text, and the same expression comes up frequently when working with Claude's responses.